Copying names from a spreadsheet, the developer of a genealogy-record transcription app types `Priya@Example.com` for one pilot user and `sam+pilot@example.com` for another. Priya connects her society's account without trouble. Sam, who signs in to Claude as `sam@example.com`, is refused.

The app uses Linked billing (beta), where people on an unreleased app's **Test users** list may link their organizations and pay for requests. Each entry must be the email address of the person's Claude account, and it must match that address exactly. Letter case is ignored, which is why Priya's capitals did no harm. A plus-addressed variant is a separate address, just as `name+test@example.com` differs from `name@example.com`. The fix is to enter `sam@example.com` in the **Test users** list on the app's **Settings** tab in the Claude Console, click **Add**, and then click **Save changes**.